A travel agency's engineer needs a small, single-purpose signing authority so claude.ai can reach a private booking server, and would rather not guess at OpenSSL flags. For the "Your own CA" option of a Claude Enterprise MCP tunnel, one command creates the certificate authority (CA). Run it with OpenSSL 3 in bash or zsh, from a new, empty directory:

```bash
(umask 077; openssl req -x509 -newkey ec -pkeyopt ec_paramgen_curve:secp384r1 \
  -pkeyopt ec_param_enc:named_curve -nodes -sha384 -days 1825 -keyout ca.key -out ca.crt \
  -config <(printf '%s\n' '[req]' prompt=no distinguished_name=dn x509_extensions=ca \
    '[dn]' 'CN=MCP Tunnel CA' '[ca]' basicConstraints=critical,CA:TRUE,pathlen:0 \
    keyUsage=critical,keyCertSign,cRLSign subjectKeyIdentifier=hash))
```

It writes `ca.key`, an elliptic-curve key on `secp384r1`, and `ca.crt`, a certificate named `MCP Tunnel CA` that is valid for 1825 days. The CA is for this tunnel only, since its key ends up in the deployment.